A museum's visitor-question bot runs on the Claude API, and its test set has just passed a careful review with nothing to fix. The developer wonders whether the eval, meaning the scored cases used to compare prompts and models, can now be left alone.

Two maintenance practices are worth adopting for a Claude API eval whatever an audit finds, and that includes a clean result. The first is treating the eval as a living suite: new production failure modes become cases, saturated items are hardened, and the judge that scores answers is re-calibrated when it drifts. The second is a periodic review in which a strong model reads the cases, the rubric and a few graded transcripts, then says where a reasonable person would disagree with a label. The museum team takes up both, although its audit flagged nothing.